A mod in Claude Code is a plugin that changes how Claude Code looks and behaves. Its contents are event handlers written in JavaScript or TypeScript. Claude Code calls a handler when an event happens, such as a tool call, a submitted prompt, or a part of the interface being drawn. Each handler has three options for the event it receives: it can watch the event, change it, or take it over.